Before migrating a museum's audio-guide writer, the developer wants to know whether her chosen model can have refused requests retried automatically on a different model, or whether she must keep her hand-written retry code.

The feature she is asking about is server-side fallback, in which the Claude API reruns a refused request on another model and returns one response. It is in beta behind the header `server-side-fallback-2026-07-01`, on the Claude API and on Claude Models on Google Cloud (Anthropic managed). Ten models support it:

- Fable: `claude-fable-5-2`, `claude-fable-5-1`, `claude-fable-5`
- Mythos: `claude-mythos-5-2`, `claude-mythos-5-1`
- Opus: `claude-opus-5-6`, `claude-opus-5-5`, `claude-opus-5`
- Sonnet: `claude-sonnet-5-6`, `claude-sonnet-5-5`

Her guide writer runs on `claude-sonnet-5-5`, which appears in that list, so she can use the feature with the model she already has.